`organization_ids[]` and `user_ids[]` are optional array filters on the Claude Compliance API's `GET /v1/compliance/apps/code/artifacts`. The first takes up to 500 organization IDs, each either an `org_...` ID or an organization UUID; list them with `GET /v1/compliance/organizations`. The second takes up to 200 owner user IDs; list them with `GET /v1/compliance/organizations/{org_uuid}/users`.

```bash
curl -G https://api.anthropic.com/v1/compliance/apps/code/artifacts \
    --data-urlencode "organization_ids[]=a1b2c3d4-e5f6-4789-a012-3456789abcde" \
    -H 'anthropic-version: 2026-10-21' \
    -H "Authorization: Bearer $ANTHROPIC_COMPLIANCE_API_KEY"
```